Organization webhook endpoints, the organization-owned HTTPS URLs that receive event deliveries from the Claude API, are a beta feature. They are not available to organizations with HIPAA readiness enabled. For other organizations, Anthropic turns the feature on individually, and calls to `POST /v1/organizations/webhooks` must include the beta header `anthropic-beta: webhooks-2026-10-07`. Without that header, or before the feature is on, requests return `404`.